**Q: I noticed `-c copy` in the step where the QuickDesign skill joins its segments. I take that to mean the stitching doesn't degrade the video. Am I reading it properly?**

You are. The QuickDesign CLI skill describes this step as "mux-only, no quality loss". It uses ffmpeg's concat demuxer, selected with `-f concat`, which reads a text file listing the segments in order, one line per file, in the form `file 'seg1.mp4'`. The skill writes that list to `/tmp/concat.txt` and produces `final.mp4` as the last of four steps in its multi-segment Seedance 2.0 R2V workflow.

```bash
printf "file 'seg1.mp4'\nfile 'seg2.mp4'\n" > /tmp/concat.txt
ffmpeg -y -f concat -safe 0 -i /tmp/concat.txt -c copy final.mp4
```